# Decision Guide: Do Anthropic's Commercial Data Practices Cover My Account?

Anthropic treats its commercial products and its consumer products separately when it describes who controls data. Work through these steps to find where an account falls.

**Step 1: Identify the plan or product.**

- Team plan or Enterprise plan: this is a Claude for Work account. A commercial customer sets it up, and it operates under Anthropic's Commercial Terms of Service.
- Anthropic API: this is also a commercial product.
- Claude Free, Pro or Max: these are consumer products. The description of Controller and Processor roles for commercial products does not address them, and they have their own separate coverage.

**Step 2: If Claude Code is involved, check the account behind it.**
Claude Code used from a Free, Pro or Max account sits on the consumer side together with those plans.

**Step 3: For a commercial product, check for Development Partner Program participation.**
Anthropic does not train its models on data shared through commercial products such as Claude for Work and the Anthropic API. That changes only if the customer chooses to participate in Anthropic's Development Partner Program. A customer that has not chosen to join keeps its data out of model training.

**Step 4: For Claude for Work, know where policy questions go.**
On the Team and Enterprise plans, the customer organization keeps control over the data that its Users submit. A User who wants to know the Claude usage policies that apply to them should ask the administrators of their own organization.